To add a large number of plugins to a Claude Tag Bundle after one big request came back with `503`, build the list up in steps: send the plugins the Bundle currently has together with a few additions, then repeat from the enlarged list. The steps are cumulative because the Claude Tag API treats every plugins request as a replacement of the list rather than an append. This API is in beta and limited to Claude Enterprise organizations.